Not every file request in a Claude Managed Agents cURL workflow has the same headers. Uploading with `POST /v1/files` uses two `-H` options, for `x-api-key` and `anthropic-version: 2026-10-21`. Downloading with `GET /v1/files/$FILE_ID/content` uses that same pair and nothing for beta. Listing the files of one session with `GET /v1/files?scope_id=$SESSION_ID` differs, because it adds a third header. That extra line is the Managed Agents beta header, `anthropic-beta: managed-agents-2026-04-01`.